**I paid for our Claude Team plan under my own name. How do I get the company's name on the invoices?**

On a Claude Team plan purchased directly on the web, the name and address on an invoice are taken from your organization's payment method at the time the invoice was issued. That's why your personal name shows up.

An owner can change this in Organization settings > Billing. When adding or updating the payment method there, check "Use a different name on invoices" to have a different name shown. The change affects future invoices only. Invoices you've already received keep the details they were issued with, because Anthropic can't edit or reissue them.